**`/plugin install` in a Claude Code session**

`/plugin install` (alias `i`) behaves differently depending on its argument in an interactive Claude Code terminal session:

```text
/plugin install
/plugin install <name>
/plugin install name@marketplace
```

With nothing after it, the command opens the plugin panel's **Discover** tab. With a plugin name alone, it opens that plugin's details in the **Discover** tab. With the qualified `name@marketplace` form, the plugin installs at user scope on Claude Code v2.1.339 or later.